Administrators of third-party (3P) Claude Desktop deployments were told to wait until all computers ran v19.9903.0 (2026-12-10) before putting new permissions into `scope`. Those permissions govern what that release introduced: access to OneNote, sharing links, and contact details in people search. All three additions belong to the built-in Microsoft 365 connector.